A café owner in Penang already keeps his accounts in Taokeh, the accounting software for Malaysian small businesses. He wants an AI assistant to help with the books, but he worries about entries appearing in his accounts that nobody has looked at.

The Taokeh connector in the Claude marketplace addresses that worry. It links Claude to one Taokeh company and gives Claude two kinds of work. Claude can read the live books, meaning the current figures in the company's accounts. Claude can also file drafts, which are pending entries that a person approves inside Taokeh.

The listing states the limit directly: "Nothing posts by itself." A draft that Claude files stays pending until someone at the café approves it in Taokeh. To set it up, the owner chooses Add to Claude on the Taokeh marketplace page and connects his company.